A podcast platform sends the same long style guide with every request for episode notes, and it also regenerates summaries of old episodes with no deadline. The developer is happy with the model but wants a smaller Claude API bill. Three measures fit. Prompt caching reduces costs for repeated context, which describes the style guide. The Batch API is for tasks that aren't time-sensitive, such as the old-episode summaries. Tracking token consumption shows where further optimization is possible, and usage tracking is available in the Claude Console.

Batch API and prompt caching discounts can be combined, so the backlog job can use both. The Batch API discount does not extend to Claude Managed Agents sessions, which have no batch mode.